**`construct_variables_names(prompt_template)`**

`construct_variables_names` is a Python helper from the Claude Cookbook notebook "Generate synthetic test data for your prompt template" (August 16, 2024). Given a prompt template, it calls `extract_variables`, the notebook's function that collects the names written in double curly braces, and returns those names as one string joined by newlines.

```python
import re

def extract_variables(prompt_template):
    return set(re.findall(r"{{([^}]+)}}", prompt_template))

def construct_variables_names(prompt_template):
    """Construct a string of variable names from a prompt template."""
    variables = extract_variables(prompt_template)
    return "\n".join(variables)
```